A job that should pick up whatever work is waiting in a self-hosted Claude Managed Agents queue and then finish needs two behaviors from the work poller: no blocking, and an end to polling when nothing is left. In the Python SDK these are `block_ms=None` and `drain=True`.

```python
client.beta.environments.work.poller(
    environment_id=environment_id,
    environment_key=environment_key,
    block_ms=None,
    drain=True,
)
```

For a blocking poll, give `block_ms` a number instead, no lower than 1 and no higher than 999.